`test-fixtures/corpus/threads/INC-2006.md` is a sample incident thread in Anthropic's `anthropics/oncall-kit` GitHub repository, headed "INC-2006 — 2026-06-02 (FICTIONAL — test fixture)". After a `ci-failure-rate` alert fires, the fictional responder Mel Ortiz works through six steps. Scoping comes first: failure rate by pipeline over 6 hours versus yesterday. A timeline check of the releases feed and of merges to `ci/` paths in the last 2 hours follows. Ortiz then reads one full failure log instead of just its summary, names the root cause, routes the fix to an owner, and resolves 30 minutes later with metrics back at baseline.

```
sum(ci.test.failures) by (pipeline)
```